A two-person team is making a homework helper app. They want Claude to look things up online and run small calculations in code, but neither of them wants to write or operate the machinery that carries those actions out.

On the Claude API, Anthropic-provided server-side tools take that work off the team. A server-side tool runs entirely on Anthropic infrastructure. The developer's part is to declare it in the `tools` parameter of the request, and Claude handles the rest. For this app, the team would declare web search for the lookups and code execution for the calculations, since both are server-side. Client-side tools work differently: Anthropic defines them, but the developer's own application code has to execute them.